# Worked example: from one March draft to an automatic run

Priya, an analyst, owes leadership a variance narrative at every close. In March she tries the Finance workflow that Claude Academy calls "Explain a variance" and lists at roughly 10 minutes: Claude Cowork takes her actuals, compares them with the prior period and with budget, and explains what moved and why.

**The first run.** Her workspace has the Finance plugin, so she uses its `/variance-analysis` skill. The skill breaks financial variances down into drivers, adds narrative explanations and waterfall analysis, and comes already knowing how to compare periods and lay out commentary.

**Her own standards.** After giving feedback on the draft, she wants those practices kept. Plugin skills in Cowork are meant to be customized, and a completed task can also be saved as a skill of its own. She types:

```
Make what we've done in this task so far into a skill, or edit the /variance-analysis skill with my feedback.
```

**A home for the work.** Since the job returns each close, she makes a Cowork project from her FY26-Close folder, which keeps instructions, memory and scheduled runs tied to that folder.

**The schedule.** She could open **Scheduled** in the Cowork sidebar, but she enters the slash command in the prompt:

```
/schedule Every Monday at 9am, if a new actuals file is in FY26-Close, run /variance-analysis against it and write the draft to that folder.
```

The customized skill now runs against the latest actuals automatically.

**The team.** Priya shares the customized skill with her teammates, so everyone on the close uses the same version, threshold, format and voice.